**Managing a telemetry destination's workspaces from Rust**

*I've been looking under `client.organization().workspaces()` for a way to add a workspace to a telemetry destination. Wrong place?*

Look under the destination instead. The Anthropic Rust SDK manages a telemetry destination's workspaces through `client.organization().telemetry_destinations().workspaces()`, which has three methods:

- `add(WorkspaceAddParams)`: `POST /v1/organizations/telemetry_destinations/{destination_id}/workspaces/{workspace_id}`, returns `TelemetryDestinationWorkspace`
- `remove(WorkspaceRemoveParams)`: `DELETE /v1/organizations/telemetry_destinations/{destination_id}/workspaces/{workspace_id}`, returns `DeletedTelemetryDestinationWorkspace`
- `list(WorkspaceListParams)`: `GET /v1/organizations/telemetry_destinations/{destination_id}/workspaces`, returns `Page<TelemetryDestinationWorkspace>`

Awaiting a call returns its listed type. Adding and removing share one path that holds both `{destination_id}` and `{workspace_id}`, and only the HTTP verb differs. The path for listing holds the destination ID alone.